**394%, 214% and 146%: adoption figures from a campus-wide Claude rollout**

Peak daily active users climbed 394% among students, 214% among staff and 146% among faculty between October and April, with steady increases in all three groups. Students grew fastest and faculty slowest. These numbers, reported in an Anthropic customer case study, describe Claude use at Syracuse University, which had issued licenses to its entire student body, faculty and staff in October 2025.